The per-message effort setting is not copied unchanged from one configuration to the next in a measured latency search on a Claude API workload. A configuration is one choice of model, effort level and thinking setting, and each has its own accepted effort levels. When a combination (a set of latency changes switched on together) is run on a configuration, per-message effort is reset to the levels which that configuration accepts.